The Freeform breakout in Anthropic's agent-sdk-workshop comes without mock data, so the participant has to supply it. Each tool category expects its data as JSON files of a particular shape. Writing those files by hand is one option, but the fastest path is to use `cp` to copy the data directory from another breakout that is close to the intended use case, and then edit the copied files.